A legal operations manager at a growing company wants to know which parts of the team's setup deserve a periodic second look. The team runs the employment-legal plugin from Anthropic's claude-for-legal repository. According to the plugin's cold-start-interview skill, which conducts the setup interview, people adjust three settings most, each for its own reason.

The first is the jurisdiction list, which changes as the footprint grows, meaning the states and countries where the company has employees. The second is the set of high-risk termination flags, which users tune as they "calibrate what's actually scary vs. what's noise." The third is the escalation matrix, which changes as reporting lines shift.

The manager can update any of the three by editing `~/.claude/plugins/config/claude-for-legal/employment-legal/CLAUDE.md` directly, or by running `/employment-legal:cold-start-interview --redo` for a full re-interview.